# Glossary: five terms you meet when syncing Managed Agents from files

These entries cover `ant apply`, the subcommand of Anthropic's `ant` CLI that creates and updates Claude Managed Agents resources from files in a repository. It needs `ant` 2.18.0 or later.

**`claude-lock.json`.** The record of which resource ID belongs to which file. The first run writes it wherever the command is run, so run it from the repository root, then commit the file. Later runs read it to update existing resources instead of creating duplicates.

**Adoption.** Taking over a resource created elsewhere. `ant apply` cannot do it. If an agent came from the Console, from `ant beta:agents create` or from an SDK, a file that describes it produces a second agent.

**Version.** What an agent gains when its file is edited and `ant apply` runs again. Anything that references the agent is updated during that same run.

**`--force`.** The flag needed when `ant` 2.18.0 or later refuses a deployment that was paused or unpaused since its last apply. The refusal happens even when the server did the pausing after a failed run. Before each use, the owner checks that nobody made other changes to the resources. A refusal of an untouched deployment on an older build has a different cause: some versions before 2.18.0 read the `async_tools` field in the deployment's response as an edit, and the remedy is to update. `ant --version` tells you which case can apply.

**`--prune`.** A flag that can remove resources. For a vault, the resource that holds credentials, removal means archiving, and archiving purges the secrets inside. A coding agent running `ant apply` for someone else never adds `--prune` or `--force` on its own.